**`onFailure` and HTTP hooks in Claude Code**

For an HTTP hook, which receives Claude Code's event data as a POST request body, the `onFailure` field treats these outcomes as failures: the connection fails, the response status isn't 2xx, or the response is 2xx but its body is neither empty nor a JSON object. With `"onFailure": "block"` set (Claude Code v2.1.295 or later), any of them blocks the action on events such as `PreToolUse`, instead of letting it continue.